**Q: We run on Claude Platform on AWS. Does the usual bearer-token curl for deleting a memory carry over?**

The AWS form of the beta Delete a Memory request differs. It targets a regional `aws-external-anthropic` host, signs with `--aws-sigv4` and your AWS credentials, and passes a session token and a workspace ID as headers:

```bash
curl https://aws-external-anthropic.$AWS_REGION.api.aws/v1/memory_stores/$MEMORY_STORE_ID/memories/$MEMORY_ID \
    -X DELETE \
    -H 'anthropic-version: 2026-10-21' \
    -H 'anthropic-beta: agent-memory-2026-07-22' \
    --aws-sigv4 "aws:amz:$AWS_REGION:aws-external-anthropic" \
    --user "$AWS_ACCESS_KEY_ID:$AWS_SECRET_ACCESS_KEY" \
    -H "x-amz-security-token: $AWS_SESSION_TOKEN" \
    -H "anthropic-workspace-id: $ANTHROPIC_AWS_WORKSPACE_ID"
```

`$MEMORY_STORE_ID` is the `memstore_...` ID and `$MEMORY_ID` is the `mem_...` ID. With no `expected_content_sha256` parameter, this Claude Platform on AWS call deletes the memory unconditionally.